Marisol, a wedding photographer, needs proof of her Claude subscription payments for her bookkeeper. She has searched her email for a bill from Anthropic and found nothing. She signed up for Claude Pro on her iPhone, inside the app.

That explains the missing bill. Anthropic issues invoices only for Claude Pro, Max, and Ultra plans purchased on the web. When someone subscribes through Claude for iOS, the Apple App Store bills them directly, and when someone subscribes through Claude for Android, Google Play does. In both cases Anthropic doesn't issue the invoices, and the receipts are kept in the subscriber's app store account.

Marisol should open her Apple App Store account and collect the receipts there. A colleague who had subscribed on an Android phone would look in his Google Play account instead.